**If I give a streaming Claude request `Duration.ofSeconds(30)` as its timeout in Java, is that 30 seconds until the first token?**

No, it limits the entire request. In the Anthropic Java SDK, a `timeout` given as a plain duration, such as `Duration.ofSeconds(30)`, also ends any stream that runs longer than that, even one that is still delivering data. A response that needs a minute to stream would be cut off at 30 seconds. What you may be after is the separate limit on silence: a started stream fails after 5 minutes with no data, and you adjust that by passing `Timeout.builder().read(Duration.ofMinutes(15)).build()` as the streaming request's `timeout`.